People who keep data in Sigma and want to work with it from inside Claude can explore that data, search through it, and query it directly from the Claude interface. The integration that provides this access is the Sigma connector, which appears in the Claude marketplace under the name Sigma and is offered there with an "Add to Claude" link.